**Q: I run a small shop and I honestly don't have time to answer a pile of bookkeeping questions. Is the ap-processor skill going to hand me a huge list every time it works through my bills?**

It is written to avoid that. The ap-processor skill in Anthropic's small-business plugin puts bills that it can't code automatically on a "needs your call" list, and its coding rules tell Claude to keep that list short and specific. The stated reasoning is that "an owner will answer four questions and will ignore forty." Each item on the list also comes with a proposed code and one line of reasoning, so you are responding to a concrete suggestion about the account or job.